**No extra method is needed for the last message in TypeScript**

When TypeScript code wants Claude's concluding reply after its tools have been called, it doesn't need to invoke a finishing method. Putting `await` in front of the runner is the whole step. After that, walk `finalMessage.content` and log the text blocks. The variable `runner` below comes from `client.beta.messages.toolRunner({...})`, the beta tool runner in Anthropic's TypeScript SDK.

```typescript
const finalMessage = await runner;
for (const block of finalMessage.content) {
  if (block.type === "text") console.log(block.text);
}
```